**`client.messages.create()` in the Anthropic SDK for Python**

`client.messages.create()` sends a message to Claude through the Claude API. In the Anthropic SDK for Python it is called on an `Anthropic` client with `max_tokens`, `messages` and `model`, and the reply is read from the `content` attribute of the returned object.

```python
from anthropic import Anthropic

client = Anthropic()

message = client.messages.create(
    max_tokens=1024,
    messages=[
        {
            "role": "user",
            "content": "Hello, Claude",
        }
    ],
    model="claude-opus-5-6",
)
print(message.content)
```

This call addresses the model `claude-opus-5-6`, sets `max_tokens` to 1024 and prints `message.content`.